**Q: Our cleanup script sometimes runs twice. If it tries to turn off a federation rule for a workspace where it's already off, will the second run blow up?**

An earlier removal won't make it fail. The Claude API's Remove Federation Rule Workspace endpoint (beta), which disables a workload identity federation rule for one workspace, is idempotent, meaning that repeating the request leaves the same result as sending it once. A call to `DELETE /v1/organizations/federation_rules/{federation_rule_id}/workspaces/{workspace_id}` succeeds even if the rule's enablement for that workspace was already removed.

Your script therefore doesn't need to check whether the rule is still enabled before sending the DELETE. Each run still needs an OAuth access token with the `org:admin` scope, and the general HTTP errors remain possible.